**Worked example: asking for the final report too early**

Anthropic's initiating-coverage skill, in the financial-services repository on GitHub, includes a sample exchange showing what it wants from Claude when a user jumps to the last of its five tasks with no earlier work done.

```
User: "Use initiating-coverage, Task 5 for Tesla"

Claude: "Starting Task 5: Report Assembly for Tesla

VERIFICATION - Checking prerequisites:
- Task 1 (Company research)... ❌ NOT FOUND
- Task 2 (Financial model)... ❌ NOT FOUND
- Task 3 (Valuation)... ❌ NOT FOUND
- Task 4 (Charts)... ❌ NOT FOUND

⚠️ VERIFICATION FAILED

Task 5 requires ALL previous tasks to be complete.
```

The scripted reply goes on to list Tasks 1 through 4 in order, says to return to Task 5 afterward, and closes with "Would you like to start with Task 1 first?"

This follows the skill's protocol for missing prerequisites: halt the task in hand, work out which earlier tasks are outstanding, carry those out first, and come back once the prerequisites are met.

The dependency rules explain why all four items are checked. Task 5 requires Tasks 1, 2, 3 and 4. Task 4 requires Tasks 2 and 3, and Task 3 requires Task 2. Only the first two are free of other tasks: Task 1 has no dependencies, Task 2 needs just historical data, either can run anytime, and the two can run in parallel.

Suppose the user agrees to begin with Task 1. The skill then has Claude read that task's reference file of step-by-step instructions at the start of the task, and only that file. The reference files are very large, so the skill forbids loading several of them at once.